An accepted request is not proof that the Claude API saved a fingerprint for cache diagnostics. On September 9, 2026, fingerprint storage became conditional on the request body: a call that sent only the `cache-diagnosis-2026-04-07` header went through and left nothing stored. The gap shows up later, as `previous_message_not_found` on the turn whose `previous_message_id` refers to that call. The fix is to put the `diagnostics` object on each turn, setting `"previous_message_id": null` on the opening one.